`$client->files->upload()` in the Claude PHP SDK uploads a file that a Managed Agents session can later mount. Its `file` argument is built with `FileParam::fromResource()`, from the class `Anthropic\Core\FileParam`, which takes an open file resource and a `contentType`. The returned object's `id` property, `$file->id`, is the file ID.

```php
use Anthropic\Core\FileParam;

$csvPath = 'data.csv';
$file = $client->files->upload(
    file: FileParam::fromResource(fopen($csvPath, 'r'), contentType: 'text/csv'),
);
echo "File ID: {$file->id}\n";
```